**When the STS client says the operation does not exist**

While setting up Workload Identity Federation (token-exchange authentication) from AWS to the Claude API, a developer may see the STS client report that the token operation does not exist. Two things need checking. First, give the client an explicit region, for example `us-east-1`. Second, confirm that the version of the AWS SDK in use contains the operation. The region matters because only regional STS endpoints serve `GetWebIdentityToken`. With the AWS CLI, the flag looks like this:

```bash
aws sts get-web-identity-token \
  --region us-east-1 \
  --audience "https://api.anthropic.com" \
  --signing-algorithm RS256 \
  --duration-seconds 300 \
  --query WebIdentityToken --output text
```